An immigration clinic student interviews a woman who fears returning home and who last entered the United States some months ago. He needs to know roughly how much time may remain to apply for protection. The Claude for Law School Clinics plugin lists this deadline in the federal table of `legal-clinic/references/plausibility-bands/IL.md`, a table that is always loaded alongside any state's. The row for the asylum one-year filing rule gives a typical range of about one year from the most recent entry, cites 8 USC § 1158(a)(2)(B), and notes that exceptions exist without listing them. The date he needs from the interview is therefore her most recent entry. The range is a plausibility window and the citation is marked for verification, so he recomputes against the statute.